One saved entry in a catering company's ordering assistant is out of date, and another is a leftover from testing. Kwame, the company's only developer, wants to read the first, correct it, and get rid of the second.

A single path template in the Claude Memory Stores beta API covers all three jobs. An individual memory is addressed by two identifiers, the ID of its memory store and its own ID:

```
GET /v1/memory_stores/{memory_store_id}/memories/{memory_id}
POST /v1/memory_stores/{memory_store_id}/memories/{memory_id}
DELETE /v1/memory_stores/{memory_store_id}/memories/{memory_id}
```

GET retrieves the memory, POST updates it, and DELETE deletes it. Kwame sends GET and then POST with the `memory_id` of the outdated entry. He then sends DELETE with the `memory_id` of the test entry.